A political science researcher is skeptical that simulated voters can match real ones and asks for numbers. Sim Francisco, a synthetic model of San Francisco's population built at the June 2026 Claude Opus 4.8 Build Day hackathon, has reported results. Running on models with an October 2023 knowledge cutoff, it forecast the 2024 presidential vote at 81.3% Democratic against an actual 83.8%. For San Francisco's March 2024 Prop A, it forecast 70% against an actual 70.38%. It also tracks prediction markets like Kalshi and Polymarket within a couple of points. The researcher should carry one caveat: Anthropic stated that Sim Francisco is an independent hackathon project that uses election forecasting as an example, and that this is not an Anthropic endorsement of AI-simulated election predictions as a use case.